# Briefing: encoded names in Anthropic RBAC permission listings

**Subject.** The `anthropic_beta_rbac_role_permissions` data source of the Anthropic Terraform provider returns a role's permissions, and two of its identifier fields may show an encoded string in place of the name an administrator expects.

**Which fields are affected.** Identifier fields under `items.resource` vary by resource kind:

| Resource kind | Fields |
|---|---|
| `organization` | `organization_id` (the organization's UUID) |
| `all_connectors` | none |
| `connector` | `connector_id` |
| `connector_tool` | `connector_id`, `tool_name` |
| `connector_scope` | `connector_id`, `scope` |

The encoding rule is documented for `tool_name` and `scope`.

**What those rows grant.** On a `connector_tool` row the action is a tool-access action, `use` or `always_allow`. On a `connector_scope` row it is `grant`: the role may be given the named OAuth scope when the connector's tokens are minted.

**The rule for tool names.** `tool_name` holds the published name of the connector tool. If that name has any character outside `[a-zA-Z0-9_-]`, or collides with a reserved form, the server encodes it as `{prefix}_{32-hex}`. The result is stable and consists of a shortened, readable prefix of the name followed by a hash. The published name cannot be recovered from it.

**The rule for scopes.** `scope` is subject to the same encoding under the same two conditions, namely characters beyond `[a-zA-Z0-9_-]` or a collision with a reserved form. The colon and the slash both fall outside the allowed set and are routine in OAuth scopes, so most `scope` values arrive in `{prefix}_{32-hex}` form.